Marcus maintains a script that must run at 3 a.m. against his company's Zoom account, when nobody is awake to click anything. He needs to know which ways of getting access depend on a person.

According to the OAuth flows guide in the Zoom plugin for Claude, kept in Anthropic's knowledge-work-plugins repository, two of Zoom's four flows need no user interaction: Server-to-Server (S2S) OAuth and the Chatbot flow. The guide calls these two-legged, because the app acts on its own. The other two are three-legged, because a user authorizes the app. User OAuth has the user act in a browser, and Device Flow has the user act on a separate device, entering a short code.

Since Marcus is automating his own account and is not building a Team Chat bot, S2S OAuth matches his job.